**Looking up the ID, limits or price of Claude Opus 5.6**

How much does Claude Opus 5.6 cost, what limits apply to it, and which model IDs identify it? Someone budgeting a Claude API project or configuring an integration can answer all three questions in one place. Anthropic collects prices, limits and model IDs on the model's overview page, titled simply "Claude Opus 5.6" and located at https://platform.claude.com/docs/en/models/opus-5-6/overview.